**When status handlers stay silent during a Claude API stream**

Handlers written for 429, 529, or one specific error code don't trigger on errors delivered as events within a Claude API stream. The Anthropic SDKs have only the stream's 200, or no status at all, for such an error. Catch the class that covers stream error events instead, for example `APIStatusError` in Python and Ruby or `SseException` in Java, and then branch on the error's `type`.

```python
try:
    ...  # read a Claude API stream
except anthropic.APIStatusError as e:
    print(e.type)
```